Three internal MCP servers with 100, 90, and 60 tools add up to 250 entries when all of them are declared as custom tools on one Claude Managed Agents (beta) agent, because each wrapped tool is charged individually. Adding the built-in toolset raises the count by just one, to 251, since the toolset as a whole is a single entry. That leaves five free slots under the limit of 256 on the agent's `tools` array.